**During a code exchange with Claude Platform OAuth we got a non-JSON 5xx with a `retry-after` header. Can we ignore the header and use our fixed one-second delay?**

No. Retry with backoff and wait at least as long as `retry-after` says. In Claude Platform OAuth (beta), a pushed authorization request (PAR) or token response with no string `error` is handled by status. Retry `429` and `5xx`, except `501`, which means Anthropic has turned the endpoint off. Any status other than `429` or `5xx` is a fault in the request.

Send each retry from your own code, because an HTTP client's automatic retries might not run for such a response. These rules cover requests other than refreshes. A refresh follows the separate refresh-failure procedure, whatever the status.